Start a Claude Tag session in Slack, or open Cowork from claude.ai on mobile or the web, and the work runs in an Anthropic-managed cloud environment. A self-hosted runner pool is a second possible home for Claude Tag sessions. For Claude Enterprise organizations, the Compliance API groups all of these as remote sessions and serves their transcripts from the remote session endpoints.